**AI in the PR review loop: governance**

"AI in the PR review loop" is a play in Anthropic's AI-native SDLC playbook (August 21, 2026) in which Claude both gives and receives pull request reviews. The playbook says the arrangement preserves separation of duties, since the agent that wrote the code has no way to approve it. A human grants approval through branch protection, informed by the review findings. Findings, fixes, ratings and approvals all land in the PR history, which makes the PR itself the audit record.